Channel reset is the Claude Tag API procedure (beta, Claude Enterprise organizations only) for clearing a Slack channel's configuration while its sessions and memory are kept:

1. Clear each setting except a reply mode, which can't be cleared.
2. If the request returns `runner_pool_restricted`, resend it without the environment setting.
3. Detach each Claude Tag Bundle if the channel's own Bundle attachments should go too.

Once the settings are cleared, the channel inherits whether Claude is on.